Before writing her first Claude Code extension, a computer science student named Adaeze wants to read a real, finished one. Short snippets haven't shown her how the files fit together or how anyone tests them.

Some of Claude Code's own features are mods, meaning plugins made of JavaScript or TypeScript event handlers called hooks. The code of some of these built-in mods is public in the `mods` directory of the Claude Code repository:

```
https://github.com/anthropics/claude-code/tree/main/mods
```

She can read `diff`, `agents-md`, `sec-default`, and `telemetry` there. Each one is a complete plugin with its hooks module and tests, so it shows both the working handlers and how they are checked. The public code covers some of the built-in mods, so she shouldn't count on finding every entry from `/plugin` in that directory.